**I assumed context editing had graduated from beta on Anthropic's own API and was only lagging on the clouds. Correct?**

It is beta everywhere it is offered, the Claude API included. Context editing, which selectively clears tool results and thinking blocks from conversation history, carries beta status on each supporting platform:

- Claude API
- Amazon Bedrock
- Amazon Bedrock (bedrock-runtime)
- Claude Platform on AWS
- Claude Models on Google Cloud (Anthropic managed)
- Claude Models on Google Cloud (Google managed)
- Microsoft Foundry

None of these lists the feature at a status beyond beta. The beta header that enables it is `context-management-2025-06-27`.